To save effort, the developer of a theater box-office assistant checks only the last few events after a disconnect to see what the Claude agent needs. The code also ticks off every event it sees as dealt with.

Both shortcuts break the recovery rules for Claude Managed Agents (beta). The tool calls still waiting for an approval or a result are worked out from the whole event history, which C# reads with `(await client.Beta.Sessions.Events.List(session.ID)).Paginate()`.

During that pass, ignore any event with no `ProcessedAt` value. A user tool confirmation that is only queued, for instance, can still be dropped. Leave such events out of the set of handled IDs as well, since the client skips those IDs when it reads the new stream.

A custom tool call whose result failed to send looks like it's waiting too, so never start one that has already run.